# Preflight worksheet: settle three values before you register

Registering a Google Cloud Storage bucket for customer-owned storage, part of Enterprise Frontier Safeguards (beta), means sending the Admin API a `provider_config` object. Its `type` is `gcp`. The other three fields need a decision first, so fill in this worksheet before you send the request.

**Project.** Write down the Google Cloud project's number and send it in `project_number` as a string, for example `"123456789012"`. A project ID such as `acme-claude-storage` is refused in this field.

**Bucket name.** Pick a name that is new, since a Terraform file creates the bucket later. The name has 3 to 63 characters drawn from lowercase letters, digits and hyphens, and a letter or digit stands at each end. It can't begin with `goog`, and `google` can't appear anywhere in it.

| Candidate | Verdict |
| --- | --- |
| `acme-claude-retention` | Follows the rules |
| `Acme-Retention` | Has uppercase letters |
| `acme-retention-` | Ends with a hyphen |
| `goog-acme-data` | Begins with `goog` |
| `acme-google-efs` | Contains `google` |

**Region.** Choose one supported region. Dual-region and multi-region locations don't qualify. The **Connect storage** dialog in the Claude Console holds the list. A request that comes back with the error code `unsupported_region` needs `us-east5` or another entry from that list.

**If a value turns out wrong.** Registration produces an External Storage, Anthropic's record of the bucket. To change any `provider_config` field before a workspace uses the bucket, delete that External Storage and register the bucket a second time with the corrected value.